**Q: I'm better at protocol design than at shipping SDK code. Does working on the MCP spec count toward moving up in the project?**

Yes. SEP-2148, the MCP Contributor Ladder (created 2026-01-15, status Final), sets out the roles and advancement criteria for the Model Context Protocol project, and it lists specification work as a recognized pathway alongside code contributions. Four kinds of activity fall under it:

- drafting or refining spec text
- authoring or co-authoring a SEP
- participating in protocol design
- compatibility analysis

Co-authorship is named explicitly, so you do not need to be the sole author of a SEP for the work to count. Because SEP-2148 is Final, it is preserved as a historical record of the design as accepted, and later changes are not reflected in it.